The Middesk plugin is an entry in the Claude plugin marketplace on claude.com. Its listing describes it as offering three things from Middesk: business verification, orders, and instant risk signals. All three reach Claude through an MCP server that Middesk itself hosts, and the plugin's marketplace page carries an "Add to Claude" button for adding it.